For a design review, Hannah, a platform architect, needs published numbers on what happens when keyword matching runs alongside vector search over source code.

The relevant technique is hybrid search with contextual BM25: BM25 keyword search that uses the same chunk-specific context as contextual embeddings, combined with semantic search. The summary table of the Claude Cookbook guide "Enhancing RAG with contextual retrieval" (September 13, 2024) listed it at 86.43% Pass@5, 93.21% Pass@10 and 94.99% Pass@20 on 248 queries over 9 codebases. Pass@k checks whether the correct chunk appears in the first k results.

In that table, contextual embeddings alone scored 88.12%, 92.34% and 94.29%, so hybrid search was ahead at k=10 and k=20 but behind at k=5. Hannah should cite the table by name, because the guide's printed hybrid run showed different figures: 88.86%, 92.31% and 95.23%.